**Q: What should eligibility criteria do, per the clinical-trial-protocol skill's template?**

Eligibility criteria are the rules listed in Sections 5.1 (Inclusion Criteria) and 5.2 (Exclusion Criteria) of the NIH/FDA protocol template bundled with the clinical-trial-protocol skill in Anthropic's anthropics/healthcare repository. Among the template's guidelines for developing them, three concern their basic content. The criteria should define the participant characteristics required for study entry or enrollment. They should identify the specific laboratory tests or clinical characteristics that will be used as grounds for enrollment or exclusion. And the risks of the study intervention, which is the drug, biologic or device under study, should be considered while the criteria are developed so that those risks are minimized.